**Giving a successor model your instructions and context**

When a familiar Claude model is deprecated, its replacement can be helped to grasp what a user needs if it is given written instructions and relevant background. A novelist, for example, might supply directions about tone together with context about the book in progress. The Claude feature that can hold both custom instructions and custom context for this purpose is a project, which Anthropic lists among its strategies for model transitions.